**Sending a whole manuscript series at once**

To catch continuity errors, a small publisher's editing tool checks a seven-book fantasy series. The developer feeds in one chapter at a time, assuming a giant request would be charged at a steeper rate. Contradictions between book two and book six slip through.

The splitting saves nothing per token. On the Claude API, Claude 4.6 and later models and Claude Mythos Preview include the full 1M token context window at standard pricing. A 900k-token request is billed at the same per-token rate as a 9k-token request.

With Claude Sonnet 4.6 at $3 per million input tokens, 9k tokens of input cost $0.027 and 900k tokens cost $2.70. The total grows with size, while the rate stays fixed. Claude Haiku 5.5 is the exception: it charges higher prices when a request's prompt is over 100,000 tokens.